Kenji builds data tools for a museum that uses Claude through Google Cloud. The agent that writes the weekly visitor digest is paused, and he is signed in with `gcloud` but doesn't know where to send the request or where his workspace ID belongs.

For Google Cloud (Anthropic managed), the beta Unpause Deployment endpoint of Managed Agents is reached through `claude.googleapis.com`. The project, the `global` location, the workspace ID and the ID of the deployment (the configured agent instance) all sit in the URL path:

```bash
curl https://claude.googleapis.com/v1/projects/$ANTHROPIC_GOOGLE_CLOUD_PROJECT/locations/global/workspaces/$ANTHROPIC_GOOGLE_CLOUD_WORKSPACE_ID/invoke/v1/deployments/$DEPLOYMENT_ID/unpause \
    -X POST \
    -H 'Content-Length: 0' \
    -H 'anthropic-version: 2026-10-21' \
    -H 'anthropic-beta: managed-agents-2026-04-01' \
    -H "Authorization: Bearer $(gcloud auth application-default print-access-token)"
```

The bearer token comes from `gcloud auth application-default print-access-token`. The POST carries no body, which `Content-Length: 0` declares.